The asset-comps synthesis phase in the `anthropics/life-sciences` repository tells Claude how to treat uncertain material in a competitive map. An unsourced finding is either left out or stated as unverified under Gaps, the map's list of what couldn't be found, verified or searched. It is never presented as fact. Launch timing and other projections are labelled as estimates, along with what they rest on, since only stated dates count as facts.